A freelance developer named Tunde has been hired to pull numbers from several outside services into one weekly report. The job breaks into many separate design questions: how to log in, how to page through long results, how to stay under usage limits, and how to make mismatched data line up. He would like help on each one separately.

The Claude marketplace plugin API Connections - Automations.app is organized that way. According to its listing, it contains 12 independent API connection skills, an API being the interface through which one program requests data from another. The listing says the skills cover secure authentication, validation, field discovery, read-only queries, pagination, sync, caching, quotas, normalization, permissions and credential lifecycle. Tunde's questions match authentication, pagination, quotas and normalization on that list. He installs the plugin from its marketplace page with "Add to Claude".